**Why a declared context window has no effect on an ID like `anthropic/claude-opus-4-8`**

A prefix, a date or a suffix doesn't hide a known Claude model name from Claude Code. IDs like `claude-sonnet-4-5@20250929`, `us.anthropic.claude-…-v1:0` and `anthropic/claude-opus-4-8` each resolve to the model they name, and `claude-opus-4-8[1m]` still maps to Opus 4.8 with `CLAUDE_CODE_DISABLE_1M_CONTEXT` set. For these recognized IDs, a window size given in `CLAUDE_CODE_MAX_CONTEXT_TOKENS` does nothing by itself. Making it apply costs you every form of compaction, because the additional variable it requires is `DISABLE_COMPACT`.